On her first morning at a game studio, Priya types `claude` in a terminal and is stopped by a login screen. She was told the studio routes AI traffic through its own proxy, and she isn't sure which account to use.

That proxy is an LLM gateway, which sits between Claude Code and the model provider. What Priya does depends on the screen that Claude Code shows. If it reads **Sign in to your organization's gateway**, she presses Enter and signs in with her company account.

If Claude Code opens on a different login screen, she has two options. She can ask her administrator how to sign in, or she can configure the gateway in Claude Code herself. The second route requires the gateway's base URL and a credential, both supplied by the studio's gateway team.